`org_ip_restriction_created`, an activity in the Compliance API feed (`GET /v1/compliance/activities`), has two optional fields describing the new entry. `ip_range` is the range added to the organization's IP allowlist, e.g. "192.0.2.0/24"; the range is not enforced while it is inactive or while the IP allowlist is turned off. `ip_range_active` is true if the range was active when added and false if it was saved but inactive. Activities recorded before these fields were added do not include them.